**Runbook: an Owner's restoration pass in Claude Organization settings**

After a Claude Enterprise organization goes from the chat-only HIPAA configuration to the unified HIPAA configuration, many settings are off until an Owner turns them back on. This runbook covers inspection, integrations, and content features. Turning any of them on does not change whether the Business Associate Agreement (BAA) covers it.

**First: inference hooks.** While hooks are off, no request is inspected, so someone should be assigned in advance to act right away. Open Data and privacy > Inference hooks, turn on hooks, then turn on Enforce verdicts.

**Second: integrations.**
- Connectors page: any connector whose terms no Owner accepted is off, with tool permissions at Blocked. Work through them individually, accepting the terms and then resetting permissions. The built-in GitHub integration is off here even if its terms were accepted earlier.
- Connectors > Desktop extension allowlist: add back each extension removed for unaccepted terms.
- Capabilities > Code execution: network egress is off unless an Owner accepted its terms. The saved domain list is intact.

**Third: content and product features.**

| Setting | Location |
|---|---|
| Artifacts (existing ones are off but not deleted) | Artifacts; accept the notice again |
| Ask your org and interactive content | Capabilities > Data sources |
| Connectors in artifacts | Capabilities > Visuals |
| Claude for Microsoft 365: "Let Claude work across apps" | Office Agents |
| Claude Design and Claude Science | Each product's own page |
| Cloud session sharing | Data and privacy > Sharing |
| Computer access | Capabilities > Remote sessions |

One task belongs to members rather than Owners: they need to approve their local scheduled tasks again.